Scrolling through a long transcript is unnecessary when you already know the ID of the event you care about. Add `?event={event_id}` to the URL of a Claude Managed Agents (beta) session and it opens at that event in the Claude Console session viewer, which Developers and Admins can use. If you would rather start from a shell, one CLI command launches that same viewer or follows the session in the terminal: `ant beta:sessions connect`.